A DevOps engineer at a publishing house already has a small program that fetches a credential, and staff currently run it and copy the result by hand. The company has Windows machines alongside other computers, and the program takes a few command-line options.

Claude Desktop on 3P (third-party) supports a credential helper script, configured through three managed-configuration keys in the Connection category. `inferenceCredentialHelper` appears in the app as "Helper script". `inferenceCredentialHelperWindows` is its Windows counterpart, shown as "Helper script (Windows)". `inferenceCredentialHelperArgs`, shown as "Helper script arguments", is where the options belong.

All three keys also work with the Admin Console. Unless a label in a key's entry says otherwise, she can set them in an MDM (mobile device management) profile or the local configuration file, or return them from a bootstrap server.